**Decision guide: when to change the model in a Claude cost project**

Start with one question: does the app have an eval, meaning a test that measures output quality? The answer decides whether the model change comes near the beginning of the work or at the very end.

**The app has an eval.** Run an eval-driven search, whose aim is lower cost at the same or better quality. This is the typical situation when an older model and prompt are being replaced by a current model. Explore model and effort together, and do it early. The eval can reveal that a stronger Claude model running at a lower effort setting is the cheaper combination, and that result is only visible when quality is being scored.

**The app has no eval.** Follow a checklist instead, in this sequence:

1. Caching
2. Input trim
3. Agent-loop hygiene
4. Output
5. Batch
6. Effort
7. Model

The model sits in seventh place because swapping it is the riskiest change available when no measurement exists to catch a loss in quality.

| Situation | Position of the model change | Reason |
|---|---|---|
| Eval available | Early, explored jointly with effort | A cheaper model and effort pairing can be detected |
| No eval | Last of seven levers | It carries the highest risk |

**The app has no eval, but someone has benchmark numbers.** Results from representative benchmark evals are not a substitute for the app's own eval. They suggest what pattern to expect, and they have to be re-measured on the application itself. Until such an eval exists, the app belongs in the no-eval branch and the model stays last.